A failed STEP import, or a missing connection to Fusion, does not leave a customer's part without a route in Claude for Manufacturing. One option is a feature list entered by hand. The other is to read the STEP file as text, with no CAD tool involved, and mark that reading as unverified. The skill that falls back on either of these is `rfq-to-quote`, whose path C1 normally attempts the import.